# Briefing: status and data handling of workload authorization grants

**Subject.** Workload authorization grants (WAG) are an agent identity feature of Claude Managed Agents. They allow an agent to call an OAuth-protected MCP server under its own identity, with no stored secret.

**Release status.** The feature is in beta on the Claude API and is available by request. It works with all models. Requests carry this header:

```
anthropic-beta: managed-agents-2026-04-01
```

**Data handling.**

| Program | Status | Detail |
| --- | --- | --- |
| Zero data retention (ZDR) | Not eligible | Sole exception: self-hosted Managed Agents under Legacy ZDR |
| HIPAA | Not eligible | True of all Managed Agents sub-features |

Sessions in Managed Agents are stateful resources. A transcript remains stored until you delete it, so removing one is an action that you take.

These terms cover three endpoints:

- `/v1/agents`
- `/v1/sessions`
- `/v1/environments`

The two rows differ in one respect. The ZDR row has an exception for a particular deployment arrangement, whereas the HIPAA status is shared across Managed Agents and isn't specific to WAG.

**Identity providers.** An organization can use an identity provider to govern which agents receive access, and this capability is also in beta. Integration details come through the access request: state which provider you use when you ask for workload authorization grants at https://claude.com/form/workload-authorization-grants. A team that plans to rely on its provider should therefore include the provider's name in that request.